**Choosing a measurement route for one Claude API latency change**

The cheapest-route rule in Claude API latency work says to test a change with the least expensive measurement that can actually detect it. For a change that alters what the model sees or writes across a task, that route is the whole eval, meaning the project's full quality test set. For prompt caching, a shorter prompt or a per-call setting, the route is smaller: a single request shape, timed with a probe.